**How is Doppel's investigation agent different from a normal URL scan?**

It digs further and then follows leads. Anthropic's case study on Doppel says the agent goes deeper than a standard scan to see what a suspicious site is really doing. It then pivots on anything unique to the threat actor, for example a phone number, a phishing kit or a dedicated server, to locate related sites and infrastructure. Whatever the agent confirms is fed back into the Doppel Threat Graph, where attacker infrastructure is mapped. As a result, the next investigation begins with more of that actor's infrastructure already charted.